**Could someone show me a complete working link that opens the Claude phone app with a prompt, a repo and a branch already filled in? I learn best from examples.**

Here is one for the Claude mobile apps on iOS and Android:

```
claude://code/new?q=Fix%20the%20failing%20test&repo=anthropics%2Fclaude-code&branch=main
```

It opens the composer for a new Claude Code session. The `q` value prefills "Fix the failing test," `repo` pre-selects the GitHub repository `anthropics/claude-code`, and `branch` pre-selects `main`. Note the URL encoding: `%20` stands for spaces and `%2F` for the slash. The `repo` value is ignored if that repository isn't in your connected GitHub account, and the link only works on an account with Claude Code access.